**Q: I'm new to Claude Code settings. Which file does `apiKeyHelper` go in, and why didn't it run when I put it in my project's settings?**

`apiKeyHelper` names a command whose output Claude Code sends as the credential for model requests. Its value is a string holding a shell command line:

```json
{
  "apiKeyHelper": "/bin/generate_temp_api_key.sh"
}
```

Any settings file accepts it: user (`~/.claude/settings.json`), project (`.claude/settings.json`), local (`.claude/settings.local.json`), or managed. The key is unset by default, and then no helper runs. As for your project, check the trust prompt. In interactive sessions, a command that comes from project or local settings doesn't run until you accept the workspace trust prompt.